**Configuring individual tools in `browser_toolset_20260801`**

Settings for a single tool inside `browser_toolset_20260801`, the browser toolset of the Claude beta Messages API, are placed under that tool's own name. The key matches the `name` carried by the tool's `tool_use` blocks, so a tool whose calls show `name: "zoom"` is configured under `zoom`. Each member tool gets one such field, and all are optional. The object collecting them is `BetaBrowserToolsetConfigs`.